A senior associate needs three things from one matter this month: a rough timeline for the team, a facts section for a brief, and a timeline centered on a witness named Ortiz.

One command in the litigation-legal plugin of Anthropic's anthropics/claude-for-legal repository covers all three. Its chronology skill is invoked as `/chronology` and takes these arguments:

```
[slug] [--format=working|sof|witness-[name]]
```

The slug identifies the matter. The format flag chooses a working timeline, a statement-of-facts (SoF) variant, or a witness-specific timeline. For a matter whose slug is `harbor-lease`, the associate would run:

```
/chronology harbor-lease --format=working
/chronology harbor-lease --format=sof
/chronology harbor-lease --format=witness-ortiz
```

In each case the skill extracts dated events, de-duplicates them and tags their significance against the matter theory.